A data analyst on a cosmetics insights team needs a cut of youth survey answers that neither a ranked list nor a brand comparison provides. She is comfortable writing database queries and wants to get closer to the tables. The Cafeteria connector for Claude can run read-only ClickHouse SQL against documented Cafeteria tables, intended for slices that the connector's other tools don't cover. Two limits shape her query. It is read-only, so it retrieves data without altering it, and results are capped at 1,000 rows. A query that would match more rows than that will not return them all. As with every query through the Cafeteria connector, it is scoped to the tables her organization is licensed for.